**Q: Our agent skills and harness have run happily on Claude Fable 5.1 for months. They're just text and plumbing, so surely they carry over to Claude Fable 5.2 untouched?**

Don't assume that. Claude Fable 5.2 behaves differently from earlier models in several ways, so review any system prompt, skill, or harness that you wrote for Claude Fable 5.1 when you move. The same goes for material written for Claude Opus 5.5.

Include your effort level in that review. Effort sets how much the model thinks, and the amount of thinking at a given level can differ between models. Rerun your effort sweep on Claude Fable 5.2 against your own evals rather than copying the old value across.